Vault the token, not the secret that buys it, when a service issues session tokens to an agent in Claude Managed Agents. Your own application makes the exchange (an OAuth client-credentials grant, for example) and saves the token it gets back as a vault credential. Were a client in the sandbox to make that exchange with a vaulted secret, the returned token would land there in readable form. The reason is that substitution for `environment_variable` credentials is outbound only.